Regulatory environments where consistency and traceability are critical call for clear audit trails and deterministic behavior. Repeatable processes such as compliance checks and document approval chains likewise benefit when work moves from one AI agent to the next in a predictable way. The pattern that offers these properties, according to Anthropic's "Building Effective AI Agents" guide, is the sequential workflow, whose control flow is predetermined and whose execution paths are defined.